**A conversation about unnecessary advisor consults**

Priya maintained a coding agent built on the beta advisor tool, in which an executor model consults a stronger advisor model. She had added a nudge, a user message reminding the executor to call the advisor if it hadn't yet, and brought her logs to Tomás.

"One-line fixes are consulting the advisor now," she said. "They never did before."

Tomás explained that this was the known trade-off: the nudge raises the call rate, and trivially simple tasks can get pushed into a consult they don't need. He asked which turn it fired on.

"`NUDGE_TURN` is 2, the default."

"That usually catches the model once it has its bearings but before it commits to an approach," he said. "Your queue mixes simple and complex work, though. Try 3, so two-turn tasks finish before the reminder goes out. Or gate it on a complexity signal, if you compute one already."

Priya mentioned a second queue of large refactors, where the executor read files for a long time and first called the advisor around turn 8. Tomás advised against a turn-2 nudge there. In Anthropic's tests, workloads whose first call normally came at turn 7 or later saw a correlated 3 to 4 percentage-point performance drop, whereas a browse workload with an 86 percent baseline call rate gained advisor use with no performance cost.

Then he noticed that the refactor agent's system prompt said "reserve the advisor for genuine uncertainty." With restraint language like that in place, he told her, the nudge should be removed altogether, because it contradicts the system prompt.